A firmware tinkerer has copies of the Claude Buddy apps in several folders, including an old one in Downloads. Before refreshing his device, he wants to be certain which copy will be pushed to it.

In the m5-onboard skill of the cwc-makers plugin, `install_apps.py` copies a directory of `.py` files onto an M5Stack device, and `--src buddy` is its shorthand for the app bundle. The shorthand is resolved in a fixed order:

1. `$M5_BUDDY_DIR`, if set. This explicit override always wins.
2. The `buddy/device/` directory inside the repo.
3. `~/Downloads/m5stack/buddy/device`
4. `~/Desktop/m5stack/buddy/device`

Most installs resolve at step 2. If he hasn't set the environment variable and his clone contains `buddy/device/`, that is the copy used, and a bundle at the Downloads path is passed over.